The dynamic workflows recipe, number 08 in the Claude Agent SDK cookbook (anthropics/claude-cookbooks), explains how to trigger a workflow from the SDK using the `Workflow` tool and `allowed_tools`, and how to stream the run's progress. It teaches reading the orchestration scripts Claude generates, including `agent()`, `parallel()`, `pipeline()`, phases and structured output schemas. It also presents fan-out with adversarial verification: one verifier runs per claim in parallel, and a skeptic agent challenges each verifier before its verdict counts.